After an internal hack week, a furniture maker's engineers kept one prototype assistant and set aside a second that suggested fabric pairings. A Go developer has been marking the unwanted one by writing "DO NOT USE" next to its identifier in a config file.

Claude Managed Agents agents are persistent objects referenced by ID, and the platform has an archive call for them. In the Anthropic Go SDK it is `client.Beta.Agents.Archive`, under the `Beta` namespace. The arguments are the context, the agent ID and an empty `anthropic.BetaAgentArchiveParams{}` struct:

```go
_, err = client.Beta.Agents.Archive(ctx, agent.ID, anthropic.BetaAgentArchiveParams{})
if err != nil {
    panic(err)
}
```

The params struct is passed even though none of its fields are set. The call returns two values, a result and an error. This code drops the result with `_` and checks `err` to learn whether the archive call failed.